**I've got two browsers connected to Claude in Chrome. How do I tell Claude Code which one to use?**

Browser selection came to Claude in Chrome with Claude Code 2.1.154, released May 28, 2026, and it offered two ways to choose. The first was to run the `/chrome` command and pick "Select browser…", then choose among the connected browsers. The second happened in the chat itself: when a browser action ran while multiple browsers were connected, you could make the choice there. Use the `/chrome` menu if you want to settle the question yourself, or pick in-chat when an action comes up. The in-chat route applied only with more than one browser connected.